**Is Claude Code really using Claude Platform on AWS?**

Before chasing IAM permissions or workspace errors, it helps to settle whether Claude Code has picked Claude Platform on AWS (Anthropic's API with AWS authentication and billing) as its provider in the first place. The quickest answer comes from a single view that names the provider Claude Code resolved, along with whichever of these were set explicitly: workspace ID, region, base URL override, and the setting that skips authentication. That view is the output of the `/status` command, typed inside a Claude Code session.